Opening a C or C++ file is what triggers the clangd language server in Claude Code, and the activation happens automatically. Two things have to be in place first. The system needs its own installation of clangd, the official LLVM/Clang language server, and Claude Code needs the plugin that integrates it. That plugin is published in the Claude plugin marketplace as Clangd LSP.